Domain entry coverage in Claude Tag leaves out several kinds of request in an Anthropic-hosted environment, because these Bundle allow and block rules apply only to Agent Proxy traffic. Pages opened with Claude's fetch tool follow the environment's network access setting. So do plain HTTP requests and some package installs. API requests and Git operations on GitHub depend on the repositories that Claude can use. Web search answers to no network setting, since it runs on Anthropic's servers. The Claude Tag API for managing domain entries is a beta limited to Claude Enterprise organizations.